**Does the social-content-engine skill start a fresh content plan each time I use it?**

No. The social-content-engine skill, part of Anthropic's Small Business plugin in the GitHub repository anthropics/knowledge-work-plugins, is built around a standing content calendar, meaning one ongoing schedule of posts that survives between sessions. The skill's calendar reference says this calendar is what makes the work "a content operation rather than a one-off campaign," and its instruction to Claude is short: "Extend it; do not rebuild it." When you return in a later session, Claude is told to pick up the calendar that already exists and add to it, so the plan from the earlier session is not thrown away and replaced.